**`sandbox` (Claude Agent SDK)**

`sandbox` is the Claude Agent SDK option that controls sandbox behavior for tool execution. Because it is a single word, the field has one spelling across the TypeScript `Options` object and the Python `ClaudeAgentOptions`. It is optional, and it is distinct from `permissionMode` / `permission_mode`, which controls what the agent can do without approval.